An agent at a print shop opens customer artwork, checks the dimensions and calls a quoting service. The container it works in mounts the whole file server and can connect anywhere on the internet. The developer wants to shrink the damage if one tool run goes bad.

In a self-hosted sandbox for Claude Managed Agents (beta), both limits are set on the developer's side. Network access follows your VPC and firewall rules, and with no egress restrictions a compromised tool execution can reach arbitrary external hosts. The fix is to allow outbound traffic only to the endpoints that the tools require, here the quoting service. For the filesystem, mount only the directories that the tools need, here the incoming-artwork folder. Tools run with whatever permissions your process has, so the process user should also get least privilege.